In the `supplier-escape-to-alternate-source` chain of the Claude for Manufacturing plugin, the Quality side of the output is the Quality Register. Its nonconformance report (NCR) step is `ncr-writeup` and its 8D corrective action step is `root-cause-capa`; each writes its own row and updates the site's register dashboard per `shared/live-dashboard.md`, including the supplier-caused flag. The chain itself adds no third write. Its Supply Chain page is only offered in the conversation and never becomes part of the register.